**Design note: keeping a shared Claude Code skill effective through long sessions**

*Distribution.* Claude Code skills reach other people in three ways: as project skills by committing `.claude/skills/` to version control, in a plugin through its `skills/` directory, or organization-wide through managed settings. This design uses a plugin, which can carry both the skill and a `hooks/hooks.json` file.

*Rules that must always hold.* Claude may follow a skill in its first response and skip a rule later. A rule of that kind moves into a hook, defined in the plugin's `hooks/hooks.json` or in a settings file. Claude Code runs the hook when its event occurs, for example before a file edit, whether or not Claude is following the skill.

*Guidance that needs judgment.* This stays in `SKILL.md`. The skill's content enters the conversation when the skill is invoked, and Claude Code does not read the file again on later turns. Instructions are therefore phrased to span the task: "Run the tests after every edit" in place of "Run the tests".

*Compaction.* After a conversation is compacted, Claude Code can keep only the beginning of an invoked skill. The most important instructions therefore open the file. A user who needs the full content back after compaction invokes the skill again.